**Standard Token Exchange** stays off on the introspection client of a Keycloak realm for self-hosted Claude Managed Agents, while **Client authentication** is on. This client is separate from the one that represents the deployment. It is conditional: the administrator adds it when the MCP server introspects tokens, and a realm whose MCP server doesn't introspect them has no need for it.